**The `--bare` flag in Claude Code**

`--bare` makes a scripted Claude Code run skip your hooks, skills, MCP servers, and `CLAUDE.md` files, both those from the repo and those from your home directory. Bare mode also doesn't use your claude.ai login, so the run has to authenticate another way. You have three choices: set `ANTHROPIC_API_KEY`, pass an `apiKeyHelper` in the file given to `--settings`, or use your cloud provider's credentials.